A project that needs full custom rendering and control should use Zoom's raw Video SDK, while one that wants a prebuilt Video SDK interface with little code should use the UI Toolkit. That rule for choosing between the two comes from the UI Toolkit 5-Minute Preflight Runbook in the partner-built Zoom plugin of anthropics/knowledge-work-plugins, which labels it the SDK selection guardrail.